**Briefing for a new team member: where structured outputs runs and what it retains**

Structured outputs makes Claude produce JSON that follows a schema you supply. Its companion, strict tool use, is switched on with `strict: true` on a tool and passes through the same grammar pipeline.

**Availability.** The feature has stable status on each of these platforms:

- Claude API
- Amazon Bedrock
- Amazon Bedrock (bedrock-runtime)
- Claude Platform on AWS
- Claude Models on Google Cloud (Anthropic managed)
- Claude Models on Google Cloud (Google managed)
- Microsoft Foundry

**Data retention.** Eligibility for zero data retention (ZDR) is qualified, and restrictions apply to Covered Models. Neither your prompts nor Claude's outputs are stored. The one thing cached is the JSON schema, which is kept for up to 24 hours since its last use. Because the period is counted from the last use, a schema that is sent again starts a fresh window. Strict tool use falls under the same terms.

**Model generations.** Behavior depends on the model version. One set of rules governs Claude Mythos Preview and all models with a version number of 5.5 or lower, a group that includes Claude Haiku 5.5 and Claude Fable 5.2. Compared with later models, this group handles responses, schema rules, complexity limits and schema caching differently. To place a model, read its version number: Claude Opus 4.8 and Claude Sonnet 5.5 are in the earlier group, while Claude Opus 5.6 is not. Claude Mythos Preview is included by name.

When reading advice about structured outputs, check the model version in your request first, since advice written for one group may not hold for the other.